**Checklist before sending browser outcomes back to Claude**

After running a turn of browser calls, count what you are about to send: the number of answers must equal the number of calls, since the Claude API refuses the following request when one is unanswered. Put the answers in a fresh message with role `user`. Give each the `id` of its call as `tool_use_id`, and copy the call's `toolset_name` (`"browser"`) onto it. These answers are the `tool_result` blocks of the browser use tool, `browser_toolset_20260801`, one for every `tool_use` block in the turn.